**Q: We hire support staff constantly and training is slow. How has Coinbase used AI to get new agents up to speed?**

Coinbase uses its Agent Assist chatbot, a Claude-based tool for human support agents. In Anthropic's case study, Varsha Mahadevan, Senior Engineering Manager at Coinbase, explained: "New agents join weekly and require proper training and familiarity with procedures." Mahadevan said the chatbot streamlines onboarding in three ways: it enables new agents to query knowledge bases, it offers multi-lingual support, and it efficiently processes a wide range of unstructured text inputs. The case study adds that Coinbase's AI tools sped up onboarding and increased support staff productivity.